`quickstart-env` is a sample environment, or sandbox definition, for Claude Managed Agents (beta). The Python SDK creates it with `client.beta.environments.create`, which accepts a `name` and a `config`, and its ID is read from `environment.id`. The config describes a cloud sandbox whose code can reach public package registries and code hosts. It lists no `allowed_hosts`, so web search and web fetch return no results there.

```python
environment = client.beta.environments.create(
    name="quickstart-env",
    config={
        "type": "cloud",
        "networking": {"type": "limited", "allow_package_managers": True},
    },
)

print(f"Environment ID: {environment.id}")
```